**How big can one request to Claude be? And does counting tokens first have a smaller cap?**

On the first-party Claude API, meaning the API that Anthropic serves directly, the maximum request size is 128 MB for both calls. Anthropic raised the limit on October 28, 2026, from the earlier 32 MB, and the change applied to the Messages API and the Token Counting API alike. A 90 MB request, which the old 32 MB limit ruled out, now fits under the size limit whether you send it to generate a response or to count its tokens.

The increase was announced for the first-party Claude API specifically. If you reach Claude through a cloud provider's platform, don't assume the 128 MB figure carries over.